**Reading error messages from client-side fallback: who raised it?**

Client-side fallback is a beta feature of Claude Platform in which SDK middleware retries a refused request on models the developer lists. Each listed model has a fallback entry, and a state object records which model answered. The errors a developer meets fall into two groups: complaints from the SDK about how the middleware was set up, and 400 errors returned on a retry.

*Complaints from the SDK*

One message says that `fallbacks` isn't supported with the middleware. The `fallbacks` request parameter duplicates the middleware's job, so the SDK stops the call before anything is sent. Either delete the parameter or route that request through a client that has no middleware.

Another message says that the state's index is out of bounds. It appears when a state object has been shared with a middleware whose fallback list is longer. Giving every client a state of its own removes the cause.

*400 errors on the retry*

A retry goes out with the settings of the original request, and the fallback model might not accept all of them. The error names the offending field. On the fallback entry, assign that field another value, or assign `null` to leave it out. The setting `speed: "fast"` is often the one at fault.

`thread_fingerprint_mismatch` is also a 400 error on the retry, but it has a remedy of its own: follow the rules that client-side fallback sets for message threads.